Devon maintains a chat backend that calls the Claude API in two ways: some requests return all at once, and others send output gradually. His error handling keys on HTTP status codes, and during busy periods the gradual path reports an event he has no rule for. That event is `overloaded_error`, which can appear in a streaming response during periods of high usage. A reference answer in the evaluation set of the Claude Cookbook guide "Retrieval augmented generation" (July 2, 2024) says it would normally correspond to HTTP status code 529 in a non-streaming context. Devon can therefore send both signals to one handler: status 529 from his non-streaming calls and the `overloaded_error` event from his streams.